**`pymongo` behind a custom tool**

`pymongo`, the Python connection to MongoDB, supplies the whole integration surface for grounding an agent on Claude Managed Agents in MongoDB Atlas: a few lines of it behind a custom tool, whose handler runs in the developer's application. The Claude Cookbook demonstrates this with a fraud-review agent, and swapping the collection and the tools adapts the same shape to other agents. Its loop dispatches each tool call, `call`, to the matching function in `handlers`:

```python
handler = handlers.get(call.name)
result = (
    handler(call.input) if handler else {"error": f"unknown tool {call.name}"}
)
```